**`resolvedModel` on a completed `Agent` result**

On the `completed` variant of the `Agent` tool output in the Python Agent SDK, `resolvedModel` reports the model that the subagent started on. Its value isn't guaranteed to match the `model` input of the `Agent` call: `availableModels` or another override can cause the subagent to start on a different model than the one requested. The field needs Claude Code v2.1.174 or later.

```python
def starting_model(result: dict):
    if result["status"] == "completed":
        return result.get("resolvedModel")
```